Code that needs a key for an entry on a Claude API telemetry destination's workspace list has to combine two values, because the entry carries no `id` of its own. The value naming the destination is `telemetry_destination_id`, and the value naming the workspace is `workspace_id`. The two jointly identify a `BetaTelemetryDestinationWorkspace`, the beta object that stands for one listed workspace.